**Annotated listing: reading a tool loop line by line in the Anthropic Java SDK**

In this beta Messages listing, `GetWeather` is a Java class registered as a tool, and `callTool` is an application method that runs a requested tool and returns its result object.

```java
import com.anthropic.models.beta.messages.*;
import com.anthropic.models.messages.Model;                     // (1)

MessageCreateParams.Builder createParamsBuilder = MessageCreateParams.builder()
    .model(Model.CLAUDE_OPUS_5_6)
    .maxTokens(2048)
    .addTool(GetWeather.class)
    .addUserMessage("What's the temperature in New York?");

BetaMessage response = client.beta().messages().create(createParamsBuilder.build());

while (response.stopReason().map(BetaStopReason.TOOL_USE::equals).orElse(false)) {   // (2)
    List<BetaContentBlockParam> toolResults = response.content().stream()
        .flatMap(contentBlock -> contentBlock.toolUse().stream())                    // (3)
        .map(toolUseBlock -> BetaContentBlockParam.ofToolResult(BetaToolResultBlockParam.builder()
            .toolUseId(toolUseBlock.id())
            .contentAsJson(callTool(toolUseBlock))
            .build()))
        .toList();

    createParamsBuilder
        .addMessage(response)                                   // (4)
        .addUserMessageOfContentBlockParams(toolResults);       // (5)

    response = client.beta().messages().create(createParamsBuilder.build());         // (6)
}

response.content().stream()
    .flatMap(contentBlock -> contentBlock.text().stream())      // (7)
    .forEach(textBlock -> IO.println(textBlock.text()));
```

1. The wildcard brings in the beta types, `MessageCreateParams` among them. `Model` is the exception and comes from the non-beta `messages` package.
2. A `while` is used because the model, here `Model.CLAUDE_OPUS_5_6`, can ask for more tools once it has results. An absent stop reason ends the loop.
3. `flatMap` over `toolUse()` keeps the tool calls and drops other blocks.
4. The reply is returned whole and unedited, with any thinking blocks included.
5. A single user message carries the results, one `tool_result` for every `tool_use` block, linked by `toolUseId`.
6. The same builder accumulates every turn and is built afresh for each request.
7. The filtering idiom from (3), applied to `text()`, prints the final answer. Before JDK 25, `System.out.println` replaces `IO.println`.

All of this code exists to give the application control over execution. Without that need, the SDK's tool runner can run the tools and send the results.